"Prompting Claude Haiku 5.5" and "Prompting Claude Sonnet 5.5" are Anthropic guides that both address mid-turn user messages and verification on coding tasks. Their baselines differ: the Haiku guide describes differences from Claude Haiku 4.5, and the Sonnet guide describes differences from Claude Sonnet 5. For Claude Haiku 5.5, further areas of difference include search, JSON output with your own tools, early stopping in long agent prompts, and system prompt adherence in chatbots.